Fee awards, Rule 11 sanctions, declaratory-judgment actions and, for patents, treble damages are the consequences named for companies that act on a triage before a lawyer has reviewed it. The risk is said to attach to sending a cease-and-desist and filing suit, and equally to refusing to stop or deciding not to sue. This warning is issued by Anthropic's infringement-triage skill, part of the ip-legal plugin in the claude-for-legal GitHub repository.